**`FORCE_AUTOUPDATE_PLUGINS` in Claude Code**

`FORCE_AUTOUPDATE_PLUGINS` is a Claude Code environment variable that concerns automatic updates of plugins. With the value `1`, it forces plugin auto-updates to happen even when the main auto-updater has been disabled through `DISABLE_AUTOUPDATER`. It can be exported in the shell for one terminal session, or placed under the `env` key of a settings file so that it applies every time `claude` runs:

```json
{
  "env": {
    "FORCE_AUTOUPDATE_PLUGINS": "1"
  }
}
```